Enterprise customers that need thorough, consistent code review coverage depend on one guarantee, according to Anthropic's case study of Greptile: no file in a pull request goes unexamined. Greptile's review agent otherwise chooses its investigative steps autonomously, and the team adds determinism at this point, where it counts. The feature it uses for that purpose is the hooks capability of the Claude Agent SDK.